A team that needs schema-following responses from Claude can get them on several platforms as a stable feature. On AWS, the options are Amazon Bedrock, including bedrock-runtime, and Claude Platform on AWS. Claude Models on Google Cloud offers the capability in both its Anthropic managed and Google managed forms. Microsoft Foundry and the Claude API support it as well. The feature in each case is structured outputs.